A chat app that should keep going while the Claude API is overloaded (HTTP 529) or is rate limiting it (HTTP 429) has three common options. It can let `SystemLanguageModel` take that turn, hold the request in a queue, or show the user a way to try again. With the beta Claude for Foundation Models Swift package, which exposes Claude through Apple's Foundation Models framework, one error case is the trigger for all three options, because both HTTP statuses arrive as `LanguageModelError.rateLimited`.